**`execution_identity` in `anthropic_beta_agent`**

`execution_identity` is an optional attribute of the `anthropic_beta_agent` resource in the Anthropic Terraform provider, which is in public beta. It sets the execution principal for runs of a Claude Managed Agents agent. Two optional nested blocks sit inside it: `aws_role` and `service_account`. The `service_account` block defines no attributes of its own, so it is written as an empty object. Omitting `execution_identity`, sending null, or sending `{"type": "service_account"}` stores the default.

```terraform
execution_identity = { service_account = {} }
```